`ANTHROPIC_IDENTITY_TOKEN_FILE` is reread by the Anthropic SDK every time it refreshes a Workload Identity Federation (WIF) access token for the Claude API. The file holds GitHub's OIDC token, which expires roughly 5 minutes after issuance. If a GitHub Actions job runs longer than the Anthropic token's lifetime, keep the file current by rerunning the OIDC fetch step periodically or by wrapping that step in a background loop.